Two consultants have a notebook prototype that enriches document chunks with context before indexing them. Noor's client runs on AWS, and Felix's client runs on GCP. Both need to move the work off a laptop and into the cloud.

The Claude Cookbook guide "Enhancing RAG with contextual retrieval" (September 13, 2024) gives each of them a starting point for deploying contextual retrieval, the approach that adds chunk-specific context to improve what a RAG system retrieves for Claude. Noor, as an AWS user, can get started with the Lambda function in `contextual-rag-lambda-function`. Felix, as a GCP user, can spin up his own Cloud Run instance and follow a similar pattern.

The difference affects their planning: Noor begins from a provided Lambda function, while Felix sets up the Cloud Run instance himself.